A communications manager at a university keeps style notes for team updates, newsletters and common questions in one long document. She wants to split them into separate files for Claude and is looking for a sensible way to divide them.

The example internal-comms skill on Anthropic's Agent Skills page divides its guidance into four files in an `examples/` directory. Its SKILL.md instruction file lists them like this:

```
- `examples/3p-updates.md` - For Progress/Plans/Problems team updates
- `examples/company-newsletter.md` - For company-wide newsletters
- `examples/faq-answers.md` - For answering frequently asked questions
- `examples/general-comms.md` - For anything else that doesn't explicitly match one of the above
```

Three files each serve one type of message, and `examples/general-comms.md` takes what the others do not explicitly match. The skill instructs Claude to load the appropriate file after identifying the communication type, so the manager can sort her notes along the same lines.